Workspace folder restrictions saved in the Enterprise Admin Console, the Anthropic-hosted console for Claude Desktop 3P configuration, don't wait for users to relaunch. Removing a workspace folder or making it read-only starts to apply in Claude Desktop before the relaunch, and it can interrupt running sessions. Some changes to the allowed and blocked plugin MCP servers likewise start to apply before the relaunch.